**Bypass-permissions mode in Claude for Government**

**Bypass-permissions mode** is a Claude for Government setting found under Config > Integrations. Release 2026.11.10.1 widened its reach as a breaking change: it began applying to Claude Desktop 1.46388.1 or later in every organization, where it had earlier applied only in organizations whose Config page has a **Claude Code** section. The default value is **Blocked**. Members whom the setting newly covered were asked to restart Claude Desktop, and they can't use the mode until an admin sets it to **Allowed**.